**Can my Claude entry point tool have required inputs?**

*The tool that opens my MCP App takes a required argument today. Does that matter once I mark it as a global entry point?*

It matters. A global entry point lets people open your app from Claude's Artifacts page with no request of their own, so make every input optional and have the app show a useful starting state when the arguments are `{}`.

Be careful in the other direction as well. Claude can pick a value for an optional input, which means that a filled-in argument doesn't prove the user chose it. Your app shouldn't treat such a value as the user's decision.